**The `verify` skill of the OneSignal plugin**

`verify` is the last of the three skills in the OneSignal plugin for Claude Code, and it checks that an integration works end to end. It builds and runs the app, then waits for the first real device subscription to register. Next it sends a real test push and confirms server-side, meaning on OneSignal's side, that the message was actually delivered.